**Once GitHub is linked, I assume I give Claude Tag its repositories from GitHub's settings, and any GitHub admin can do it. Right?**

Neither part is right. You grant repositories in Claude Tag admin settings, not in GitHub's settings, and doing so requires the **Owner** role or the **Claude Tag Admin** permission in your Claude organization. There is one narrower path: a channel manager can add repositories to their own channel, limited to repositories that their GitHub account is an admin of. A channel manager who isn't a GitHub admin of a repository needs an Owner or someone with the Claude Tag Admin permission to grant it.